**Q: Our homegrown eval cleared the checks that `/claude-api hillclimb` requires before round 1. Does that mean it's fully audited?**

No. Those pre-round checks are only the must-pass subset of the full eval audit. Before hill-climbing a Claude-powered app (improving it round by round against a fixed eval), the audit should cover three parts of the eval: the cases, the runner and the grader. This applies with particular force to a homegrown eval like yours, because an eval that was not built with the `/claude-api build-eval` flow has never been through those checks. Run the whole audit on your eval, and treat the round 1 checks as the portion that has to pass before the loop may start.